**Channel video scopes in Zoom Video Management**

The endpoints List channel videos, Add channel videos and Delete channel videos handle the videos of a channel in Zoom Video Management. In the granular OAuth scopes reference kept by the partner-built Zoom plugin's oauth skill (anthropics/knowledge-work-plugins), each has a plain scope, shown here, and an `:admin` variant such as `video_mgmt:delete:channel_videos:admin`.

```
List channel videos     video_mgmt:read:list_channel_videos
Add channel videos      video_mgmt:write:channel_videos
Delete channel videos   video_mgmt:delete:channel_videos
```